A loop in which one model call writes and another critiques needs a way to send prompts and a way to read structured fields from the replies. In the Python evaluator-optimizer recipe of the Claude Cookbook (December 2024), prompts go to the model through `llm_call`, and the text inside a named XML tag comes out through `extract_xml`. Both arrive in one import line, and the recipe builds its three functions, `generate`, `evaluate` and `loop`, on top of them.

```python
from util import extract_xml, llm_call

response = llm_call(full_prompt)
feedback = extract_xml(response, "feedback")
```